Some customer questions take a human agent a while to answer, because the agent has to do research or check several sources. Claude can rapidly pull information from very large knowledge bases, process it, and combine it. A support operation that depends on this kind of speed has what the Claude customer support agent guide calls a need for quick information synthesis, one of its reasons to employ Claude.